The employee handbook at Amara's company exists in two versions, a Word file that she edits in human resources and a PDF that staff download. A new hire with low vision starts soon, and Amara wants to know whether either version will get in the way.

For documents, the Accessfy Accessibility Checker – WCAG 2.2 plugin in the Claude marketplace provides the slash command `/doc`. It checks a Word (.docx) or PDF document for accessibility problems with Accessfy, so Amara can run it on the .docx handbook and then on the PDF. The two formats differ in one respect. Checking applies to both, while the repair that the command offers is stated for Word files. Amara can therefore have `/doc` repair the Word handbook, and use it on the PDF to learn what problems that copy has.